Halfway through a hotel booking chat, the property's rules sometimes change, and Beatriz's Java concierge app restarts the whole conversation with fresh instructions to Claude. She would prefer to supply system instructions partway through. Her finance lead also wants more detail on output token usage.

Version 2.35.0 of the Anthropic Java SDK, released 2026-05-28, added support for mid-conversation system blocks, the feature to look at in place of restarting. It also added `usage.output_tokens_details` and support for the claude-opus-4-8 model.

A separate addition came on 2026-06-24, when version 2.44.0 gave the client support for `system.message` streaming events. For the system blocks, the usage details or claude-opus-4-8, Beatriz needs at least 2.35.0. If her stream handler must also deal with `system.message` events, 2.44.0 is the version to require.